The Databricks connector for Claude Cowork lets Cowork read the semantic layer and run SQL against the lakehouse, which means the answer to a data question arrives together with the query behind it. The Snowflake connector is optional for this kind of work. It lets Cowork query the warehouse directly, which helps when the answer isn't in the semantic model yet. Both are set up under Customize → Connectors.